A shop owner has last quarter's sales in a spreadsheet saved as XLSX, a supplier contract in DOCX and a price list in CSV. She wants Claude to look at all three and wonders whether she has to convert them first.

All three formats are on the list of document types that Claude accepts as uploads: PDF, DOCX, CSV, TXT, HTML, ODT, RTF, EPUB, JSON and XLSX. The contract and the price list can be attached as they are. The spreadsheet carries one extra condition, because XLSX uploads require code execution and file creation to be enabled in the account. She should turn that on before she attaches the sales workbook.